Before writing a line of code for a gym's class-scheduling assistant, a developer sketches the plumbing: notice when Claude asks for a function, run it, wrap the output in the right format, append everything to the history, and call the API again. The assistant needs only ordinary functions, such as listing classes and reserving a spot.

Claude Platform recommends the tool runner for most tool use implementations, because it automatically handles those jobs: tool execution, result formatting, and conversation management. Without it, the application must itself react to each Messages API response whose `stop_reason` is `tool_use`, the value meaning that Claude is calling a tool the application runs. It would execute every `tool_use` block and return the results to Claude. With the tool runner handling that loop, the developer's work goes into the scheduling functions.